To learn whether Anthropic needs a policy exception to reach your S3 bucket for Enterprise Frontier Safeguards customer-owned storage (beta), check how the AWS account was created. In most cases the team that manages your AWS organization's policies can say whether a resource control policy (RCP) denies AWS STS actions to outsiders. An early request helps, because the change often belongs to another team. With **Sign up for AWS (new)** the answer is always yes: AWS manages that organization's policies, which include the statement `DenyAnyoneOutsideMyOrgAndAWS` in `ManagedAccountResourceControlPolicy`.